A vendor sells a connector that loads Claude conversation metadata into customers' data warehouses. Its strict schema rejects any record with an unlisted app name or an extra key, so one unfamiliar value could halt a nightly load.

Session data from the Compliance API, available to Claude Enterprise organizations, calls for forward-compatible handlers. The `product_surface` field names the product a session came from, with values like `cowork` or `claude_code`, and new product surfaces ship over time. Handlers should pass unrecognized values through unchanged and ignore fields they do not expect.

This Python function copies only the needed fields and does not check the surface against a fixed list:

```python
def to_row(session):
    return {
        "id": session["id"],
        "user_id": session["user"]["id"],
        "surface": session["product_surface"],
    }
```

The warehouse column should be nullable free text, since local sessions report `null` when the product was not recorded.